# Connector Request Blocks in Claude Enterprise

The connector directory on claude.ai lists connectors, and members of a Claude Enterprise organization can ask for one through a Connector Request. A Connector Request Block stops the organization's members from asking for one directory connector in claude.ai. The block has no ID of its own. It is identified by `directory_connector.id`, the ID of the connector it covers.

A block comes into being in one of three ways:

1. A call to the Set Connector Request Block endpoint.
2. Denying a Connector Request with `block`.
3. An owner declining the connector with a block in claude.ai.

Whichever route sets it, the block does not expire. It stays until one of three actions removes it:

1. A call to the Delete Connector Request Block endpoint.
2. Approval of the connector's Connector Request.
3. An owner enabling the connector in claude.ai.

Blocks and requests are separate things. A block can exist for a connector that no member ever asked for, and it is independent of a Connector Request's `status`. Reading the status of a request therefore does not tell you whether the connector is blocked.

These endpoints belong to the Connectors API of the Claude API, which is in beta and is offered to Claude Enterprise organizations only. Claude Platform (Claude Console) organizations cannot use it, and neither can organizations with HIPAA readiness enabled. Where it is available, `GET /v1/organizations/connector_request_blocks` lists the blocks an organization has.